**Timeline: How Austin Lau went from no coding experience to two working marketing tools**

Austin Lau is a growth marketer at Anthropic. His path with Claude Code was described in an Anthropic article dated January 26, 2026, and it ran in roughly this order.

**Before Claude Code.** Austin had never written a line of code in his life.

**At the launch of Claude Code.** He had to Google how to open a terminal on his computer. The product's purpose was unclear to him: "As a marketer, it just didn't really click—the use case wasn't obvious to me yet."

**The decision to try it.** A colleague at Anthropic had posted a guide in the company's Slack workspace explaining how a non-technical employee could install Claude Code. Austin decided to follow it.

**The first project.** He asked Claude for a very simple calculator app, only to see how it would respond. By his account, Claude created the back end and a simplistic front end and then told him how to run the app. That experiment changed his view of what he could achieve in his work tasks.

**One week after picking up the guide.** Austin had two workflows. One was a Figma plugin that generates variations of ad creative with a single click. The other was a Google Ads copy workflow that helps him brainstorm and refine ad copy and exports it to upload-ready CSV files. Anthropic reported that work which had taken 30 minutes per ad now took 30 seconds.

**January 26, 2026.** Anthropic published the story under the title "How Anthropic's Growth Marketing team cut ad creation time from 30 minutes to 30 seconds with Claude Code," noting that Austin built Figma plugins and automated ad generation workflows without writing a single line of code.